**The authorization code: one exchange within five minutes**

`code`, the authorization code from a Claude Platform OAuth (beta) callback, is single use and valid for 5 minutes. The app exchanges it at `https://auth.claude.com/v1/oauth/token`:

```json
{
  "grant_type": "authorization_code",
  "code": "CODE_FROM_CALLBACK",
  "redirect_uri": "https://app.example.com/callback",
  "code_verifier": "PKCE_CODE_VERIFIER",
  "client_id": "YOUR_CLIENT_ID",
  "client_assertion_type": "urn:ietf:params:oauth:client-assertion-type:jwt-bearer",
  "client_assertion": "JWT_FROM_YOUR_IDENTITY_PROVIDER"
}
```

`redirect_uri` must repeat the value from the authorization request. The `request_uri` that the pushed authorization request (PAR) endpoint returned for that request is single use as well, with a 10-minute lifetime.